**A transcript that shows hours but no days**

Kwame, a data engineer, has a Claude Code conversation that stretches across several days. After he set a custom clock layout of `"%H:%M"`, the transcript viewer lists only entries like `18:05`, and he can't tell Monday's work from Wednesday's.

The cause is how the `timeFormat` setting treats a strftime pattern, which is any value containing `%`. In the transcript viewer, the pattern is the entire timestamp, so the date appears only if the pattern includes date directives. Kwame edits his settings file, because `/config` offers presets only:

```json
{
  "timeFormat": "%Y-%m-%d %H:%M"
}
```

Both the transcript viewer and the turn duration message now show times such as `2026-09-01 18:05`, with the date in front of the clock. The `timeFormat` key requires Claude Code v2.1.257 or later.